**What happens if two processes call `agents.update()` on one Claude Managed Agents agent at about the same time and neither passes `version`?**

Both updates apply unconditionally, and the most recent one silently replaces the other. Neither caller receives an error, so the process that lost has no signal that its change was overwritten. `version` is optional on an update, and leaving it out fits a hand-rolled sync loop that owns the agent, such as a CI script pushing checked-in agent definitions. With two independent writers, no single loop owns the agent. In that case supply the `version` you last read, which is the recommended default. A mismatch then returns a 409, and the caller re-reads the agent and retries.